**A shared drive or tunnel that the runner's VM still needs**

At an architecture firm, the Linux VM that hosts a Claude Code self-hosted runner mounts a file share and keeps a tunnel to another office. The administrator, Wen, is preparing the firewall file that confines the runner to the self-hosted Agent Proxy (public beta) and wants both connections to survive.

The nftables runner egress rule can break the VM's own network mounts and tunnels, such as SMB, VXLAN and WireGuard. For each one the VM needs, Wen adds a line to `/etc/claude-runner-egress.nft` above the last `drop` in the `output` chain, and she does it before loading the rule:

```text
ip daddr <smb-server-ip> tcp dport 445 accept
ip daddr <tunnel-peer-ip> udp dport <peer-port> accept
```

The first example covers an SMB server on TCP port 445, and the second covers a tunnel peer on its UDP port.